Overriding the model for a single invocation of Claude Code's Agent tool is done through the tool's `model` parameter, which version 2.1.72 restored. Version 2.1.72 also supplied a way out of an `EnterWorktree` session. The tool that Claude Code added for leaving such a session is named `ExitWorktree`.